Five task prompts make up the test set for the slide-generating agent in Anthropic's Eval-Driven Agent Development workshop, and they are stored in `tasks.json`. The rubric that decks are scored against is written as declarative grader definitions in `src/graders.ts`. Per-task outputs are placed under `runs/`. Applying each of the graders to each of the tasks is the work of the harness, which is the file `src/eval-runner.ts`.